**After editing `claude_desktop_config.json`**

`claude_desktop_config.json` holds the list of Model Context Protocol (MCP) servers that Claude for Desktop uses, under its `mcpServers` key. Adding an entry there, such as a Python weather server named "weather" that is launched with `uv`, is followed by two more steps: save the file, then restart Claude for Desktop.